The `/batch` command in Claude Code can run outside a git repository when a `WorktreeCreate` hook is configured. That hook supplies custom logic for creating isolated working directories in place of git. This use needs Claude Code v2.1.281 or later. Every `/batch` subagent publishes its change using the project's own version-control commands. A subagent that can't open a pull request reports what it published instead.